# Pre-Flight Checklist: A Rust Project That Uses Message Batches

Work through these items before running code that calls the Claude API's Message Batches feature from the Anthropic Rust SDK. A Message Batch is a set of requests submitted in one call, with results fetched after the batch ends.

**1. Tokio's `time` feature is enabled.** The program has to pause between status checks, and the pause is `tokio::time::sleep(std::time::Duration::from_secs(60)).await`. Add the dependency with the feature turned on:

```
cargo add tokio --features time
```

**2. The batch types are imported.** They live in `anthropic::types::messages::batches`, while `StopReason`, which says why a message ended, sits one level up in `anthropic::types::messages`:

```rust
use anthropic::types::messages::StopReason;
use anthropic::types::messages::batches::{
    BatchCreateRequest, BatchCreateRequestParams, MessageBatchProcessingStatus, MessageBatchResult,
};
```

The first two batch names serve the code that builds requests, `MessageBatchProcessingStatus` serves the polling loop, and `MessageBatchResult` together with `StopReason` serves the code that reads results.

**3. No batched request is built from `MessageCreateParams`.** A request inside a batch takes `BatchCreateRequestParams` instead. Search the batch code for the other type name and replace it.

**4. The parameter builder sets the model, the messages and the token limit.** With `prompt` holding the user's text and `MessageParam` in scope, it should read like this and end in `.build()`:

```rust
let params = BatchCreateRequestParams::builder()
    .model("claude-opus-5-6")
    .messages([MessageParam::user(prompt)])
    .max_tokens(16000)
    .build();
```

**5. Each `params` value is wrapped before submission.** The values passed to `batches.create` are `BatchCreateRequest` items, each made with `BatchCreateRequest::builder().custom_id(id).params(params).build()`, where `id` is an identifier that your program picks.